**What request reads an Idira SWA trust domain's settings, and which credential does it take? My Anthropic one?**

Use a Secrets Manager access token, since the request goes to Idira's Secrets Manager API rather than to Anthropic. Put that token in `TOKEN`, replace `acme` with your tenant subdomain, and replace `prod.example.com` with the name of your Secure Workload Access (SWA) trust domain:

```bash
curl -sS "https://acme.secretsmgr.cyberark.cloud/api/swa/trust-domains/prod.example.com" \
  -H "Authorization: Token token=\"$TOKEN\"" \
  -H "Accept: application/x.secretsmgr.v2+json"
```

For Workload Identity Federation to the Claude API, the field you want in the response is `jwt.discovery_endpoints.oidc_discovery_url`, the OpenID Connect (OIDC) discovery URL. Removing `/.well-known/openid-configuration` from its end gives the issuer URL.